A tech lead maintains an internal library on GitLab and an open-source tool on GitHub. He asks Claude to help with a bug in each and wants to know what form the results will take, so that he can tell reviewers where to look.

Claude Tag hands work back differently on the two services. On GitHub, it produces draft pull requests authored by the Claude GitHub App. On GitLab, it manages issues and comments on merge requests through the API. For the library, reviewers should therefore watch the issue or the merge request's comments. The GitLab token authenticates API requests and not git, so pushing to any project over HTTPS fails. For those GitLab writes, the token needs the `api` scope, because `read_api` is read-only.